**Q: I want to skip the confirmation Claude Code shows before bypassPermissions mode. I'll just put the setting in the project's `.claude/settings.json`, right?**

The setting you want is `skipDangerousModePermissionPrompt`, which skips the confirmation dialog that appears before bypassPermissions mode, but the project file is the one place it cannot go. Its scope is user, local, or managed:

- User settings: `~/.claude/settings.json`
- Local settings: `.claude/settings.local.json`
- Managed settings: what your organization deploys

The project and local filenames look alike, so check which one you have open. `.claude/settings.local.json` is valid for this key and `.claude/settings.json` is not.